**Q: Can the Claude Office add-in be blocked only on documents carrying a certain label, while it keeps working everywhere else?**

Yes, with a statement in the `access_policies` key that includes a `resource`. A statement without a `resource` applies everywhere, exactly like an entry in `disabled_features`. A statement with one is scoped to matching documents, identified by Purview sensitivity label or, for the open document, by file path. This example denies `addin.access`, the action that lets the add-in run, on open files with a given label:

```bash
access_policies='[{"effect":"deny","action":"addin.access","resource":{"type":"open_file","identifiers":[{"type":"mip_label_guid","equals":"<guid>"}]}}]'
```

Replace `<guid>` with the label's GUID from Purview.